**Q: Slack's API keeps giving me a "team ID". Is that what the Claude Tag API means by workspace ID, or does it want my `wrkspc_` one?**

It's the team ID. Slack's API calls a workspace a team, so Slack's own workspace ID is its team ID. An ID that starts with `wrkspc_` identifies a Claude Platform workspace and is unrelated.

In the Claude Tag API (beta, Claude Enterprise organizations only), the first letter identifies Slack's own IDs. A workspace ID starts with `T`, or with `E` for an Enterprise Grid, and appears in `slack.workspace_id` and the `slack_workspace_id` query parameter. A channel ID starts with `C` or `G` and appears in `slack.channel_id` and the `slack_channel_id` query parameter.